An operator can validate a settings file for Claude Managed Agents sandboxes on Kubernetes, and read the objects it would produce, while leaving the cluster alone. One detail matters on GKE: the output uses `v1alpha1` for the template and warm pool unless an extra flag says the cluster serves `v1beta1`. The tool for this is `helm template` against the `cma-sandboxes` chart, shown here with that flag:

```sh
helm template cma oci://us-docker.pkg.dev/anthropic-public-registry/sandboxes/charts/cma-sandboxes --version <version> --namespace cma -f cma-values.yaml --api-versions extensions.agents.x-k8s.io/v1beta1
```

Omit `--api-versions` and its value in the other cases.